Kofi owns a catering company and is curious what Claude is supposed to look for in his old emails in order to write like him. The shared `voice-profile.md` file in Anthropic's Small Business plugin lists ten traits to extract, so that the result is specific enough to imitate:

- The exact greeting, such as "Hi Dana," versus "Good morning Dana,".
- The exact sign-off, including full name or first name only.
- Sentence length: the average, and whether sentences run long or clipped.
- Contractions: "I'll" or "I will".
- How often exclamation marks appear.
- Directness: whether the ask comes in line 2 or line 6.
- Product language, meaning what he calls his own service.
- Regionalisms, including local phrasing and trade slang.
- Formality: first names immediately, titles or neither.
- Never-dos, the words and structures absent from every sample.

The file says the never-dos matter most.